**Decision guide: which Unbounce Landing Page Builder skill fits the request?**

Unbounce Landing Page Builder, a plugin for Claude, bundles an Unbounce connector (it connects to mcp.unbounce.com) with four skills: mcp-ai-builder-authoring, mcp-feedback, mcp-modernize and mcp-page-authoring. The questions below match a request to one of them.

**Is the page an Unbounce AI Builder v1 page?** The skill to use is mcp-ai-builder-authoring. It explains how to build such a page or edit one through Unbounce MCP, with tools that include `get_ai_builder_catalog`, `create_ai_builder_page`, `get_ai_builder_document`, `edit_ai_builder_page` and `create_ai_builder_variant`.

**Is it an imported Classic page variant with absolute positioning that should become responsive?** That is the case for mcp-modernize. Working through Unbounce MCP, it takes the imported, absolutely-positioned Unbounce Classic variant and rewrites it as clean responsive HTML. Requests to modernize a page or to make a page responsive point here.

**Is a Classic page being authored from HTML/CSS/JS?** Best practices for that job come from mcp-page-authoring.

**Is the request a comment on the Unbounce MCP tools and not a change to a page?** Then mcp-feedback applies. Whether the comment reports a bug, offers praise, asks for a feature, expresses confusion or is something else, the skill records it straight to the team with the `submit_feedback` tool. No copy/paste step is involved.